Safety Cases API access, in beta, is broad on each platform that offers it, and each platform has its own thing to restrict. On Claude Platform, every Console Admin API key created while the API is available gets the access, so limit who can create and hold these keys, and delete any that aren't needed. On Claude Platform on AWS, the Safety Case IAM actions cover every workspace. The Safety Case IAM permissions on Claude Models on Google Cloud (Anthropic managed) do too. Limit who gets either set.